**Reference card: names and defaults of the email settings in self-hosted Claude Managed Agents**

Seven settings control the email that a self-hosted Claude Managed Agents server sends for risk detection, the feature that reports new high-risk sessions from a daily check and announces when it pauses an agent. Each setting has a dotted name and a matching environment variable.

| Setting | Environment variable | Default |
| --- | --- | --- |
| `mail.host` | `CMA_MAIL__HOST` | None |
| `mail.port` | `CMA_MAIL__PORT` | `587` |
| `mail.from` | `CMA_MAIL__FROM` | None |
| `mail.recipients` | `CMA_MAIL__RECIPIENTS` | None |
| `mail.username` | `CMA_MAIL__USERNAME` | None |
| `mail.password` | `CMA_MAIL__PASSWORD` | None |
| `console.url` | `CMA_CONSOLE__URL` | None |

The second column can be derived from the first. Put `CMA_` in front, write the name in capitals, and replace the dot with two underscores. A single underscore follows `CMA`, while the pair sits between the group and the key, as in `CMA_CONSOLE__URL`.

One row out of seven carries a default: the port, `587`. The remaining six start out empty.

Having a variable name doesn't make the environment the right home for a value. On Docker Compose and Kubernetes, six of the settings go in the settings file. The exception is `mail.password`, the password for the account named in `mail.username`, which the server accepts from the environment alone, as `CMA_MAIL__PASSWORD`.

The last row lies outside the `mail` group. `console.url` holds the address at which people open the console on your server, and the alerts link to it. It isn't among the three required settings (`mail.host`, `mail.from` and `mail.recipients`), but an alert sent while it is empty contains no link.